Players of a text-adventure game type a move and see "something went wrong" once their story has run long. The developer's server shows a 400 error on every new message for those sessions.

Each story is a Managed Agents session (beta) with a session budget, a hard dollar cap. At or over that budget, any event that would start new work, such as `user.message`, is rejected with status 400. The error names the settle events still accepted, which only wrap up work already in progress:

- `user.tool_confirmation`
- `user.tool_result`
- `user.custom_tool_result`
- `user.interrupt`

The session is paused and idle, not terminated. To let a player continue, the server updates the session with a `max_list_cost` strictly above the consumed list cost, or removes the budget for good, and then sends the move again as a `user.message`.